Claude for commerce includes a Claude Code plugin alongside its working shopping and merchant agents. The plugin treats your clone of the blueprint's repository as its reference: it reads that code and builds an agent of the same design against your own systems. Steps for installing it are in the README of the repository at https://github.com/anthropics/commerce-agents. Claude for commerce itself is open source and meant to be forked and adapted; it is neither a supported product nor a hosted service.